Outside counsel inherits a client's preliminary patent review and needs to learn what was examined, for which countries, and what was left out.

In a memo from the `fto-triage` skill (ip-legal plugin, Anthropic's claude-for-legal repository), two sections answer this. Subject records the product, process or feature, and the technical detail relied on, such as a spec, diagram, public page, code or engineer's description. It also records the jurisdictions in scope (make, use, sell, offer, import, per § 271) and the timing: pre-launch, near-launch or shipping.

Search scope records the databases searched, or "no database search run". It gives the query or approach, the date window and the jurisdictions that the search covered. Its last item states what wasn't searched, as applicable: named-assignee sweeps, SEP (standards-essential patent) declarations, NPE (non-practicing entity) portfolios, design patents and foreign equivalents.